Claude for Outlook is the add-in whose release completed general availability for Claude's Microsoft 365 add-ins. There are four such add-ins, and Anthropic's Claude changelog states that when the Outlook one left public beta and became generally available on all paid plans, all four were generally available. The Outlook add-in serves a user's inbox and calendar.